The "Protocol Deviations" example text in the template of Anthropic's clinical-trial-protocol skill also addresses the Institutional Review Board (IRB). Protocol deviations must be sent to the reviewing IRB per its policies, and the site investigator is responsible for knowing and adhering to the reviewing IRB's requirements. The text adds that further details about the handling of protocol deviations will be included in the Manual of Procedures (MOP).